After upgrading Anthropic's Python library, a site reliability engineer at an online retailer opened her monitoring dashboard and found no calls to Claude in it. The app was still working, and the logs showed no errors.

The cause is the change of HTTP layer in Anthropic's Python SDK 1.0, which moved from httpx to httpx2, a maintained, API-compatible fork. Tracing and mocking tools built on httpx, such as OTel, Sentry or respx, stop seeing SDK traffic after the move, and no error is raised to signal it.

Anthropic's instruction is to call `httpx2.alias_httpx()` at startup:

```python
import httpx2

httpx2.alias_httpx()
```

The same call applies to a test suite that mocks requests with respx. Anyone on Python SDK 1.0 who relies on httpx-based tracing or mocking should add it.